**Keeping Python variables between Claude code execution requests**

Variable bindings and other Python interpreter state can carry over from one Claude Messages API request to the next, under two conditions: programmatic tool calling is in use, and the requests reuse the container. This behavior of the code execution tool is called REPL state persistence. It is what version `code_execution_20260120` adds on top of `code_execution_20250825`, and version `code_execution_20260521` also provides it. Select a version through `type` in the `tools` entry:

```json
{ "type": "code_execution_20260521", "name": "code_execution" }
```